A film festival's scheduling agent works through screening conflicts with an organizer, then swaps its instructions from "draft" to "final program." The restarted conversation comes back with a 400.

The agent uses a message thread (beta, header `message-threads-2026-08-12`), where the Messages API holds the conversation so later requests carry only new messages. New `system` or `tools` values need a new thread, created with the full conversation. On Claude Fable 5.2, Claude Mythos 5.2, Claude Fable 5.1, Claude Mythos 5.1, Claude Opus 5.6, Claude Opus 5.5, Claude Sonnet 5.6, Claude Sonnet 5.5 and Claude Haiku 5.5, that change invalidates the `thinking` and `redacted_thinking` blocks already in the history, so the create request can fail with a 400. Leaving out every block of both types avoids the error, and the model then answers without that earlier reasoning.